Analytics or runbook skills are the markdown instruction files that Anthropic's data team mounted in Claude Tag for its Slack analytics agent, alongside a knowledge skill covering tables and the semantic layer. As described in August 2026, they include forecasting, cohort and retention analysis, funnel analysis, charting and analytical writing. The team reasoned that conventions like these usually live in someone's head and are only occasionally documented, and that writing them down as skills lets Claude apply them as consistently as a data scientist would.